**Checking a model for async tool support in code**

Before your code answers a tool call with a `tool_result` block whose `status` is `"running"`, it can confirm that the chosen model handles async tools. On the Claude API, look the model up in the Models API and read the value at this path:

```
capabilities.async_tools.supported
```

If your SDK lacks the types for async tools, which launched on the Messages API on December 9, 2026, move to the latest SDK version.